Dario Amodei, co-founder of Anthropic, was previously a member of the MacCoss Lab at the University of Washington. The lab develops Skyline, open source protein analysis software that has been in active development since 2008. Anthropic notes this connection in a footnote to its article on how Skyline's principal developer, Brendan MacLean, onboarded Claude Code to the lab's codebase.